**Design note: modeling the data controls response in an internal tool**

Our admin tool calls the Claude API's beta endpoint for updating Google-managed project data controls, which hold a Google Cloud project's encryption key and storage bucket settings for Claude on Google Cloud's Agent Platform. This note records how we store what comes back on HTTP 200.

*Discriminator.* We confirm that the top-level `type` equals `"google_managed_project_data_controls"` before reading further. The other top-level fields are `cmek`, `project_number`, `storage` and `updated_at`.

*Project number.* The column is text. The API returns `project_number` as a string, such as `"123456789012"`, and we keep it that way so it can go straight back into the URL path.

*Timestamps.* `updated_at` and `expires_at` are strings shaped like `"2019-12-27T18:11:19.117Z"`, so one parser handles both.

*Retired keys.* The `cmek` object, for the customer-managed encryption key control, has a `type` and, in the sample where that type is `"disabled"`, a `retired_keys` list:

```json
{
  "expires_at": "2019-12-27T18:11:19.117Z",
  "external_key_id": "ekey_01SDCCSbTxrXDpWc1phhtcfK",
  "region": "us"
}
```

Each row therefore needs an `ekey_...` External Key ID, a region code and an expiry.

*Retired buckets.* These get a separate table because their fields differ. Under `storage`, a `retired_buckets` entry has `bucket_name`, `expires_at`, `project_number` and `region`, with no External Key ID. Since `project_number` appears both here and at the top level, the two are stored in distinct columns.

*Regions.* We do not restrict `region` to a fixed list, because Anthropic may add regions.